**Who is responsible for moving agents off an old model?**

*I saw a retirement date for the model that my agents run on. I figured Claude Managed Agents would roll them forward to a successor on that day. Do I need to do anything?*

Yes, the move is yours to make. Claude Managed Agents (beta) doesn't switch your agents to a newer model. Look up the retirement date on the Model deprecations page, and update everything that uses the model before then.

That covers agents that use it as their model or advisor model, agents that other agents list, existing sessions and scheduled deployments. After retirement, creating a session with an affected agent version returns a 400 error, new turns in existing sessions on that model fail, and an affected scheduled deployment fails its next run and stops starting sessions.